**Curious how this works under the hood: how can the Claude API tell me my system prompt changed without having a copy of the old one?**

It compares fingerprints instead of text. When a Messages API request includes the `diagnostics` object, cache diagnostics stores a fingerprint made only of cryptographic hashes and token-count estimates, keyed by the response `id`. On your next call, you pass that `id` as `previous_message_id`, and the API builds the new request's fingerprint and checks it against the stored one. Anthropic does not store the raw text of your prompts or Claude's outputs for this feature. The fingerprint is scoped to your organization and workspace, expires after a short period, and is used for no other purpose. Requests that omit `diagnostics` get no fingerprint at all.